# Code review: a Python helper that reads a Get Spend Limit response

This Python function handles replies from the Claude API's beta Get Spend Limit endpoint (`GET /v1/organizations/spend_limits/{spend_limit_id}`). It receives the HTTP status and the parsed JSON body. The submitted version:

```python
def summarize(status, body):
    if status == 403:
        return body["error_code"]
    if body["amount"] > 10000:
        return "large limit"
    return "small limit"
```

**Comment 1: `amount` is text.** In the endpoint's example response, `amount` is the string `"50000"`, so comparing it with an integer raises a `TypeError` in Python. The value also arrives alongside `currency` (`"USD"`), `period` (`"daily"`) and the boolean `is_enabled` (`true`), and a summary is more useful with them.

**Comment 2: wrong error path.** The endpoint's specific codes live at `error.details.error_code`, three levels into the body. The one defined for this call is `spend_limits_admin_api_writes_not_enabled`, sent with status 403.

**Comment 3: other failures fall through.** General HTTP errors of the Claude API can occur here too. The function should read spend limit fields only on a 200, where the body is a `BetaSpendLimit` object. The example of that object has `type` equal to `"spend_limit"` and also includes `id`, `auto_raise`, `created_at`, `scope` and `updated_at`.

**Comment 4: from the calling code.** The author asked whether the request must carry `anthropic-version`. On this endpoint that string header is optional; `2026-10-21` is the value used in the example request.

Revised version:

```python
def summarize(status, body):
    if status == 200:
        return (body["amount"], body["currency"],
                body["period"], body["is_enabled"])
    details = body.get("error", {}).get("details") or {}
    return (status, details.get("error_code"))
```